# Refactoring Recipe: Splitting a Long `Tools` Literal into Go Helpers

A call to `client.Beta.Agents.New` for Claude Managed Agents (beta) becomes deeply indented once its `Tools` slice is configured. Every element has the type `anthropic.BetaAgentNewParamsToolUnion`, so each one can move into a small function of your own.

The first helper builds the agent toolset, which includes tools such as web fetch and web search:

```go
func agentToolsetNoWeb() anthropic.BetaAgentNewParamsToolUnion {
    return anthropic.BetaAgentNewParamsToolUnion{
        OfAgentToolset20260401: &anthropic.BetaManagedAgentsAgentToolset20260401Params{
            DefaultConfig: anthropic.BetaManagedAgentsAgentToolsetDefaultConfigParams{
                PermissionPolicy: anthropic.BetaManagedAgentsAgentToolsetDefaultConfigParamsPermissionPolicyUnion{
                    OfAuto: &anthropic.BetaManagedAgentsAutoPolicyParam{},
                },
            },
            Configs: []anthropic.BetaManagedAgentsAgentToolConfigParamsUnion{
                {OfWebFetch: &anthropic.BetaManagedAgentsWebFetchToolConfigParams{Enabled: anthropic.Bool(false)}},
                {OfWebSearch: &anthropic.BetaManagedAgentsWebSearchToolConfigParams{Enabled: anthropic.Bool(false)}},
            },
        },
    }
}
```

Three nested values make auto the toolset's default permission policy. `DefaultConfig` holds the defaults, `PermissionPolicy` inside it is a union, and `OfAuto` picks the variant with an empty struct. `Configs` sits beside `DefaultConfig` and addresses individual tools. Its two entries set `Enabled` to `anthropic.Bool(false)`, one for web fetch and one for web search, so the toolset stays on the agent without its web tools.

A second helper adds the tools of an MCP server that the agent lists in `MCPServers`:

```go
func mcpToolset(name string) anthropic.BetaAgentNewParamsToolUnion {
    return anthropic.BetaAgentNewParamsToolUnion{
        OfMCPToolset: &anthropic.BetaManagedAgentsMCPToolsetParams{MCPServerName: name},
    }
}
```

Its argument is the `Name` given to the server in `MCPServers`, not the URL. The slice then shrinks to two lines:

```go
Tools: []anthropic.BetaAgentNewParamsToolUnion{
    agentToolsetNoWeb(),
    mcpToolset("github"),
},
```

Both elements coexist. Listing the MCP toolset leaves the agent toolset in place, and the agent has the two together.